**Q: In the riv2025-long-horizon-coding-agent-demo, `make reset` just clears some parameters and leaves the generated app alone, doesn't it?**

No, it resets all state, and the generated app's branch goes with it. The CLAUDE.md of this archived AWS re:Invent 2025 demo lists the command as the first step of a new test run:

```bash
make reset
```

It does three things. It deletes the `agent-runtime` branch, which is where the agent commits the app it generates. It clears SSM, and it empties S3. After the reset, the documented steps continue with rebuilding the Docker image if code or prompts changed, then creating a GitHub issue to trigger the agent.